One or two tasks at a time is where local coding agents bottleneck, and these agents also can't verify their own work and must compete for resources on the developer's own machine. That picture of local agents hitting a ceiling comes from the description of a Code with Claude session in which Alexi Robbins of Cursor explains how the company built cloud agents, each with its own isolated virtual machine.